**Q: First version of ClaudeForFoundationModels with `claude-opus-5-5`?**

That was 0.2.1, released on 2026-09-22. The addition of the model `claude-opus-5-5` was the single feature listed for that release of ClaudeForFoundationModels (the anthropics/ClaudeForFoundationModels repository).

If you are upgrading to 0.2.1 from 0.1.4, you also cross version 0.2.0, released on 2026-09-09, which carried a breaking change: it adopted Xcode 27 beta 5 and began replaying assistant turns as the API sent them. Check the model name carefully too. `claude-opus-5` is a different model that was added in 0.1.4 on 2026-07-24, and Opus 5.6 was added in 0.2.4 on 2026-12-21.